At a research lab, a Python script summarizes hundreds of papers overnight with Claude. Its author follows progress through scattered `print` statements and wants a structured record per request.

The Anthropic Python SDK supports OpenTelemetry and can emit a span, a record of one operation, for each request it sends. Install or upgrade the SDK, and add the OpenTelemetry SDK only if the script doesn't use it yet:

```bash
pip install --upgrade anthropic
pip install opentelemetry-sdk
```

Then register a tracer provider, the object that creates spans, before the first call to trace:

```python
from opentelemetry import trace
from opentelemetry.sdk.trace import TracerProvider
from opentelemetry.sdk.trace.export import ConsoleSpanExporter, SimpleSpanProcessor

provider = TracerProvider()
provider.add_span_processor(SimpleSpanProcessor(ConsoleSpanExporter()))
trace.set_tracer_provider(provider)
```

A `client.messages.create` call on an `Anthropic()` client now prints an `anthropic.messages.create` span to the console, with no change to the call itself.